**Q: With a name like Video Generator, I assume the MegaScenes plugin for Claude runs my text through some generative AI video model. Is that right?**

No, at least not according to MegaScenes, the company that makes it. Its listing for the Video Generator plugin in the Claude marketplace says: "Cards rendered locally without a generative media model." The cards are the ordered pieces of text that the plugin turns into an MP4 with animated titles, accent shapes and transitions. MegaScenes makes two claims in that sentence: the rendering of the cards happens locally, and no generative media model takes part in it. Both are the developer's own description of how its plugin works.